**Q: Text editor tool on Claude Sonnet 5.6: what version string and name? Coming from Claude Sonnet 4.**

The version is `text_editor_20250728`, and the tool's name is `str_replace_based_edit_tool`. Claude Sonnet 5.6 accepts no other version of the text editor tool, so an earlier version left in your Claude Sonnet 4 code has to be replaced.

Two more items belong in the same update. Search your tool handler for the `undo_edit` command and delete the code that deals with it. Then, if the application also uses code execution, upgrade that tool to `code_execution_20260521`. These steps also cover code written for earlier Sonnet models, such as Claude Sonnet 3.7.